Someone working with a Claude Code session through a Remote Control client lost access to one slash command in version 2.1.285. That release of Anthropic's agentic coding tool changed the command so that Remote Control clients cannot run it anymore. The command affected by this restriction is `/claude-api`.